**Q: Which Anthropic Python SDK method refreshes a Linked billing customer's token?**

There isn't one: no SDK covers `auth.claude.com`, so in the Claude Platform OAuth beta you make the call over HTTP. Send a `refresh_token` grant with your app's `client_id` and a client assertion, a JWT from your identity provider for your app's **Expected audience**. `httpx2` comes with the Anthropic Python SDK. This plain call reads the assertion from the file named by `CLIENT_ASSERTION_FILE` and has no failure handling:

```python
import os
from pathlib import Path

import httpx2

assertion_file = Path(os.environ["CLIENT_ASSERTION_FILE"])

response = httpx2.post(
    "https://auth.claude.com/v1/oauth/token",
    json={
        "grant_type": "refresh_token",
        "refresh_token": refresh_token,
        "client_id": "clid_01ABcDeFgHiJkLmNoPqRsTuV",
        "client_assertion_type": "urn:ietf:params:oauth:client-assertion-type:jwt-bearer",
        "client_assertion": assertion_file.read_text().strip(),
    },
    timeout=10,
)
```

Substitute your own `client_id`; `refresh_token` is the customer's stored refresh token.